**Why opting out of telemetry can hide Claude Code features**

Some Claude Code features appear only after the tool fetches feature flags from Anthropic, so a session that skips the fetch goes without them. Environment settings are one cause to check when a command or option is missing. The fetch is skipped when a value that disables it is set on any of four variables: `DO_NOT_TRACK`, `DISABLE_TELEMETRY`, `CLAUDE_CODE_DISABLE_NONESSENTIAL_TRAFFIC`, or `CLAUDE_CODE_DISABLE_FEATURE_FLAGS`. Which values count differs by variable.